A ninth-grade department head wants three versions of an argument lesson without ending up with three different assignments on three different topics. She asks what is allowed to change between them.

Rule R6, "Invisible modifications," in the ELA reference of Anthropic's `k12-lesson-differentiation` skill draws the line: same text, same prompt and same core task across tiers where pedagogically possible, with only the supports differing.

Three things can differ among the below, at and above tiers: the scaffolds embedded in student materials, optional teacher-provided supports during conferring, and the depth of the extension or reflection prompt.

Four things should not differ: the text students read, the writing purpose or prompt, the structural challenge the standard targets, and the topic or context.

In her lesson, every student reads the same passage and writes the same argument. One version might add an organizer, and another might carry a deeper extension prompt.